**Is disabling operator-only authentication permanent?**

*Nervous about a one-way door. How is it done for a Linked billing app, and can we undo it?*

You can undo it. Operator-only authentication is the default that lets your operator service account bill a linked customer without their access token. To disable it, open your app's **Client authentication** tab in the Claude Console. Under the operator service account, turn on **Disable operator-only tokenless authentication**, then confirm in the dialog box. The API calls this setting `disable_operator_only_auth`. Turning that same setting off restores the default.

First make sure you hold a refresh token for every linked customer and that their access tokens work. Linked billing is part of Claude Platform OAuth, a Beta Service.